A graduate student in public health wants to build a small assistant that looks things up for her, and she assumes she will need several cooperating programs before anything works. She asks whether a simpler layout exists to study first.

Anthropic's claude-cookbooks GitHub repository has one in its `claude_agent_sdk` folder, which holds recipes for building agents with the Claude Agent SDK. The file `research_agent/architecture_diagram.md` draws the research agent as a short chain: the user talks to a single Research Agent, and that agent calls a set of tools. The diagram is written in Mermaid, a text notation for diagrams, and these two lines carry the chain:

```
User[User] --> Agent[Research Agent]
Agent --> Tools[Tools]
```

Only one agent appears in the picture, so she has three parts to understand: the person asking, the agent in the middle, and the tools it uses.